One data point cannot confirm product-market fit; the pattern must persist over several iteration cycles. How complete a product feels is also not the measure of readiness. What counts is genuine evidence of fit, weighed together with the founder's intuition in a judgment call about advancing to the Launch stage. Anthropic's "The Founder's Playbook: Building an AI-Native Startup" gives these as the terms for ending the minimum viable product (MVP) stage.